Two hours into a database migration with Claude Code, Elena's conversation is stuffed with early exploration that no longer matters. The last few exchanges, though, hold exact column mappings that she wants kept word for word. She has considered starting over and pasting those turns into a new session.

The Rewind menu offers a better fit. Claude Code 2.1.141, released May 13, 2026, added the option "Summarize up to here" to that menu. It compresses earlier context while keeping recent turns intact. Elena opens the Rewind menu and uses "Summarize up to here" at the point where the exploration ended. The older material shrinks to a summary, and the recent turns with her column mappings stay as they were.